Fixed fields are the request settings that must hold the same value on every request of a message thread, the beta Claude Messages API feature that stores a conversation briefly on the server. They are `model`, `tool_choice`, `thinking`, `mcp_servers`, `context_management`, `output_config`, the `skills` in `container`, top-level `cache_control`, and the set of `anthropic-beta` values. One exception sits inside `mcp_servers`: each server's authorization token is not part of the fixed value. A continue request has to match what the thread's create request set for all of these.